**Q: For bug fixes with Claude, I've heard you should commit the failing test before asking for the fix. True, or overkill?**

True, according to Anthropic's AI-native SDLC playbook (August 21, 2026), which advises writing the failing test first. Ask Claude to reproduce the bug as a test, run it, and confirm that it fails for the reason you expect. Commit that test. Only after that should you ask Claude to make it pass without editing the test, with a hook that blocks edits to test files enforcing the restriction. The playbook's reasoning is that a test that existed before the fix, and that the agent couldn't rewrite, is proof the bug is gone.